# Loud and silent failures in a Claude ZDR setup

When you separate end customers (your own customers) who are eligible for zero data retention (ZDR) from those who aren't, some mistakes produce an HTTP error and others have to be looked for.

## Silent: look for these yourself

**Wrong retention setting.** No error reports it. An organization admin has to open the Data retention page in the Claude Console (platform.claude.com/data-controls/retention) and, if a dropdown menu appears at the top, step through the workspaces. The expected state is standard (30-day) retention for ineligible customers and no standard retention for eligible ones.

**Wrong workspace.** On the Claude API, send one request through each workspace and read the `anthropic-workspace-id` response header, which should equal that workspace's ID. Before ZDR access is on, use a model that doesn't require data retention for this.

## Loud: read the status

**Test request to a model that your terms cover, through the eligible workspace.** A `404`, or the `400` for model-specific data retention requirements, is what you get until access is on. Enabling 30-day retention there is the wrong fix. Contact your Anthropic account team if the error persists, or if that workspace turns out to have standard retention.

**Marking a user profile as eligible** (beta `platform-efs-attestation-2026-11-05`):

| Status | Possible causes | Action |
| --- | --- | --- |
| `400` | The `elst_` list version ID is unpublished or retired, or the organization has no list access. | Correct the ID or resolve access. |
| `403` | The credential lacks the role, or the organization can't mark end customers. | Fix the role. Otherwise, verify that the terms were accepted and that the credential belongs to the organization serving end customers. |
| `503` | Anthropic couldn't check access. | Retry. |